If an answer memo needs to follow your structure and sound like you, a sample does the work: Claude Cowork matches an example placed in its working folder. Knowing which parts of a draft deserve the first check is a separate need, and it is met by including the phrase "flag anything you're not confident about" in the prompt given to Cowork.